Reducing the need for manual review is what drove the 80% cost savings, measured against traditional translation methods, that a claude.com case study reported for the customers of one localization platform. The same study said that more than 80% of the platform's AI translations needed no post-editing before publication and met human translation quality standards. Both figures belong to Lokalise, which includes Claude in its suite of AI models.